Priya, a freelance translator, wants one place in Claude for all her work on a cookbook. She plans to write "French to English, keep metric units" in the summary field and expects Claude to follow it.

What she needs is a Claude project. To create one, she hovers over the left side of her account and clicks "Projects," or goes straight to claude.ai/projects. She then clicks "+ New Project" in the upper right corner and enters a name and a description.

Her plan has one flaw: Claude does not have access to a project's name or description, so a rule typed there never reaches it. In a classic project, the rule about metric units belongs in the project instructions, which she adds with "Set project instructions" and Claude uses in all of that project's chats.